`run_research_session`, a helper defined in the Claude Cookbook context engineering notebook (Python), is called twice on the same follow-up prompt to measure the benefit of the Claude API memory tool, `memory_20250818`. Both calls use `S2_TASK` and `max_turns=12`. One gets an empty storage handler and the other gets `memory`, the handler from Session 1. File reads and context size are then compared.

```python
empty_memory = MemoryToolHandler()
run_research_session(S2_TASK, memory_handler=empty_memory, max_turns=12, label="memory/s2-without")
run_research_session(S2_TASK, memory_handler=memory, max_turns=12, label="memory/s2-with")
```